Having the roundup of unread messages waiting before Slack is even opened is possible in Claude Cowork once a user has saved their sweep as a skill named /message-sweep. They can tell Claude: "Set up a scheduled task: run /message-sweep every weekday at 8:00am against Slack, Teams, and Gmail, and post the topic-grouped sweep with drafts to me as a Slack DM." The other route is Scheduled in the sidebar. Either way, the scheduled task uses the live connectors every weekday morning.